**Auditing our Rust worker: from which places should custom tool code ever get invoked in a Claude Managed Agents loop?**

Exactly two, in the Managed Agents beta:

1. At once, when an `AgentCustomToolUse` event has `evaluated_permission` of `Allow`.
2. Later, for a call that arrived as `Ask` and that you approved, once the server echoes your answer as a `UserToolConfirmation` event whose `result` is `Allow`.

Both paths send the tool's `String` output back under the call's ID, and both are skipped if the call already has a result. A shared closure keeps them identical. Below, `run_custom_tool` is your function, `send` posts one event to the session, and `UserEvent` is `BetaManagedAgentsEventParams`:

```rust
let run = |id: &str, name: &str, input: &serde_json::Value| {
    let output: String = run_custom_tool(name, input);
    send(UserEvent::user_custom_tool_result(id, output))
};
run(&call.id, &call.name, &call.input).await?;
```